**How long is the pause between retry attempts in the Anthropic Python SDK? I believed it was a fixed delay, yet the gaps I measure vary.**

No fixed delay is involved. The SDK picks the wait in one of two ways. If the response includes a `retry-after` header, the SDK waits as long as that header says. Otherwise it uses a short exponential backoff, in which the pause grows from one attempt to the next.

That explains the variation you see. A 429 Too Many Requests response with `retry-after` is retried after the time the header gives, while a connection error brings no response headers and falls to the backoff. By default there are at most two such pauses per request, since `max_retries` is 2 and a request gets up to three attempts.